**Q: We got an activity saying the Claude Desktop allowed folders changed, yet the folder counts before and after are identical. Bug in the feed?**

Matching counts are expected in some cases. The Compliance API update type `claude_desktop_allowed_folders_changed` (`ClaudeDesktopAllowedFoldersChanged`), returned by `GET /v1/compliance/activities` inside a `ClaudeOrganizationSettingsUpdated` activity, records a change to the organization's folder lists for the Claude Desktop option "Allow only the folders on the list". An edit to those lists can leave the number of folders as it was. That happens, for example, when one folder replaces another, or when a folder is made read-only. Logic that discards entries with equal before and after counts would therefore drop real edits to the lists.